Claude in Microsoft Foundry applies a 1.1x price multiplier to deployments hosted on Azure that use the US Data Zone Standard deployment type. It is the same multiplier that the Claude API charges for US-only inference with `inference_geo: "us"` on Claude 4.6 and later models. The `inference_geo` parameter is not applicable on Foundry. There, the deployment type is what keeps inference within the United States.